**What permission policy does a custom tool get if I leave the field out?** *C# shop, declaring a private MCP server's tools on a Claude Managed Agents agent.*

It gets `always_allow`. In Claude Managed Agents (beta), that is the default for custom tools, including ones that wrap an MCP server's tools for a self-hosted worker to serve. The `always_ask` default you may know belongs to tools reached through the MCP toolset, and a wrapped tool doesn't inherit it just because an MCP server is behind it.

Set the policy explicitly on every wrapped tool. In C# the field is `PermissionPolicy`, the same name Go uses. Java and PHP call it `permissionPolicy`, and Python uses `permission_policy`.